Eric Liu, a product manager at Notion, argues that "the challenge of deploying agents at scale is really about collaboration." In a Q&A with Anthropic about Claude Managed Agents, he said agents currently feel very one-to-one, a person and an agent in an interface, whereas a whole team needs approval processes. Liu sees this as the same problem Notion solved for human collaboration, and said patterns like suggested edits, version history and shared knowledge bases are critical for agent and human collaboration too.